**Exercise with solution: the export that the user called off**

*Problem.* An assistant on the Claude Messages API has an async tool for data exports, meaning that the call `toolu_07` was answered at once with `status: "running"` and is completed later. The final message in `messages` is this progress update, whose request failed, so no response from Claude follows it:

```json
{
  "type": "tool_result",
  "tool_use_id": "toolu_07",
  "content": "Job 31: tables 1 to 4 exported. Still running.",
  "status": "running"
}
```

Table 5 has since completed. The user now cancels and closes the session. What should the application do?

*Solution.* It kills job 31 in its own code, because no tool result can halt an export. A `failed` result only lets Claude know that the call has ended.

It then replaces the block above. Appending would be wrong here, as Claude hasn't responded after the call's last result. Since the replaced block is a progress update, its output moves into the new one, or the news about tables 1 to 4 is lost:

```json
{
  "type": "tool_result",
  "tool_use_id": "toolu_07",
  "content": "Job 31: tables 1 to 4 exported. Table 5 exported. This tool call was stopped before it finished. Its outcome is unknown.",
  "status": "failed"
}
```

The text opens with the job ID, continues with the output, and closes with the stop sentence.

No request is sent. Work on the conversation has stopped, so the stored result waits and takes effect the next time the conversation goes to the API.

*Variation.* Had the user dropped only the export and kept chatting, the `failed` result would go in the next request.